**Q: With so much precomputed, does Netomi's ADX do any live reasoning?**

It does, but selectively. According to Netomi Founder and CEO Puneet Mehta, the Agentic Digital Experience (ADX) product has a stream-based agentic runtime, which keeps interpreting what the customer is doing, which elements are on screen, and how they relate to one another. As customers browse, the runtime draws on work prepared earlier by primed reasoning, Netomi's method of working through much of a brand's complexity in advance. Mehta said the runtime saves live reasoning for what is actually changing.